Tool runner hooks are the intervention points in the Claude SDK tool runner (beta), the helper that automates the agentic loop. On every iteration the runner yields the assistant message before any requested tool has run, and your code can step in. Error interception, result modification and per-turn parameter changes are all handled this way without a hand-written loop. The hooks belong to the SDK helper; they are not separate parameters of the Claude API. Human-in-the-loop approval remains the exception and calls for the manual loop.